An admin dashboard for a subtitle-translation service needs a panel showing what Anthropic's record of each studio client holds. The designer's mockup has three boxes: client details, account standing, and recent translation prompts.

Two of those boxes match a Claude Platform user profile, the record that lets Anthropic tell one end customer's Claude API requests from others'. The first is whatever the service itself sent in `POST /v1/user_profiles`, such as `external_user_details` or `metadata`. The second is any program status or enforcement status, and Anthropic is the party that sets those.

The third box has no counterpart, because conversation content is not part of a user profile. The prompts and Claude's translated lines won't be found there, so the designer either removes that box or fills it from the service's own records.